"Missing Message Loop" is a common mistake in Windows Zoom Video SDK apps, as described by the Zoom plugin's video-sdk skill in Anthropic's knowledge-work-plugins repository. If `sdk->joinSession(context)` is followed by a loop that only sleeps, no Windows messages are processed and the delegate callbacks never fire. The corrected version pumps messages with `PeekMessage`, `TranslateMessage` and `DispatchMessage`, calls `Sleep(10)`, and repeats until done.

```cpp
// WRONG - callbacks never fire
sdk->joinSession(context);
while (true) { Sleep(100); }  // No message pump!

// CORRECT - process Windows messages
while (!done) {
    MSG msg;
    while (PeekMessage(&msg, NULL, 0, 0, PM_REMOVE)) {
        TranslateMessage(&msg);
        DispatchMessage(&msg);
    }
    Sleep(10);
}
```